**Q: I manage Claude Code for our organization, and developers install their own mods. Has anything been done so our managed rules hold up against those?**

Yes. Claude Code 2.1.299 (October 14, 2026) improved enforcement against user-installed mods, meaning mods a person adds themselves as opposed to ones installed by managed settings. The improvement covered three organization-level controls: managed permission rules, managed hooks, and organization MCP tool names.

The same release added a note in `/plugin` and in `claude plugin validate` that names a mod's hooks that are skipped where an organization manages Claude Code. Have developers run `claude --version` to confirm that they're on 2.1.299 or later.